Anthropic's access to a customer's bucket and to any key should stay in place when a platform on Claude Platform deletes that Enterprise Frontier Safeguards (EFS) customer's user profile. The platform has the customer keep the bucket, the key if there is one, and the access to both. Before the customer removes that access, the platform talks to its Anthropic account team.